**The browser says the code expired during Claude for Government sign-in**

Suppose a user begins signing in to Claude for Government from Claude Desktop, steps away, and returns to a browser message that the code has expired or to a sign-in that timed out. Beginning the sign-in once more solves it, because each new attempt comes with a fresh code. The likely cause is Claude Desktop's waiting limit: it gives up on a pending sign-in after about five minutes.